The score-by-split chart in a hillclimb eval report on Claude Platform takes its title from a metric id, namely the metric used to compute the split scores. That id is stored in `state.json` as `summary.headline_metric`. The scores themselves have the type `SplitScore`, and each is optional. The headline one, drawn with confidence interval bars, is `summary.test`, while the remaining two are `summary.val` and `summary.train`.